Claude for Financial Services works with Word documents in four main ways. It drafts investment memos and committee presentations. It creates due diligence reports in which the findings are structured. It generates summaries of market research, and it produces portfolio update letters. Word is one of the common financial document formats it supports, alongside Excel and PowerPoint.